**Q: What happens if I leave out the topic, start time and timezone when running the Zoom plugin's create-user-and-meeting example?**

A: Defaults fill them in. In the Zoom plugin's "User and Meeting Creation Chain" use case (Anthropic's knowledge-work-plugins repository), `provisionUserWithMeeting` names the meeting "<first name>'s Meeting", starts it one hour from now as an ISO string, sets the duration to 60 and uses the timezone 'America/Los_Angeles':

```javascript
topic: meetingInfo.topic || `${user.first_name}'s Meeting`,
type: 2,
startTime: meetingInfo.startTime || new Date(Date.now() + 3600000).toISOString(),
duration: meetingInfo.duration || 60,
timezone: meetingInfo.timezone || 'America/Los_Angeles'
```

These values are passed to the helper `createMeetingForUser`, whose own timezone fallback is 'UTC'. Since `provisionUserWithMeeting` always supplies a timezone, 'America/Los_Angeles' is the one used when you omit it.